Besides its presets (`"auto"`, `"12-hour"`, `"24-hour"` and `"24-hour-utc"`), Claude Code's `timeFormat` setting takes a strftime pattern and writes each interface time with it. Any value that contains a `%` is read as a pattern. Any other value that isn't a preset counts as `"auto"`. Because `/config` lists only the presets, a pattern has to be added to a settings file. The key requires Claude Code v2.1.257 or later. This example produces times such as `18:05`:

```json
{
  "timeFormat": "%H:%M"
}
```